# Decision guide: new Workspace or new Claude Console organization?

The Claude Console offers two levels of separation. A Workspace is a collaborative space inside one organization. A separate organization stands on its own, independent of your existing one.

**Choose a Workspace when the goal is to split API resources by use case.** Teams in the same organization can keep different projects in different Workspaces, up to a ceiling of 100 per organization. An Organization Admin has to do the setup, because no other role can create a Workspace. The admin visits platform.claude.com/settings/workspaces, clicks "Create workspace," types a name, picks a color that makes the Workspace easy to recognize in the Console, and confirms by clicking "Create workspace" once more.

**Choose a separate organization for a different legal entity or for separate billing.** The new organization has its own members, its own billing, and its own Workspaces.

| Need | Fit |
|---|---|
| Separate two use cases within one team or company | Workspace |
| Different legal entity | Separate organization |
| Separate billing | Separate organization |

The second option has an email constraint to plan around. Each email address can create only one Console organization, and signing up again with an address that already created one returns you to that organization. The new organization needs a work email address that isn't already registered with Anthropic. The limit covers creation only: the same email can be invited to other organizations and switch between them.